**Q: Does Claude's Compliance API just show logins, or can we see actual conversations? And does having it make us compliant?**

It goes well beyond logins. The Compliance API is the content-carrying record for Claude. It carries activity feed events, chat data, and file content, so it can answer "what was said" and "what was shared" as well as "who logged in when." For Claude chat it is generally available on Enterprise plans, excluding Public Sector organizations, and it is also generally available for Claude Platform customers.

Turning it on does not settle your second question. Whether the Compliance API meets a specific legal or regulatory requirement is a call for your organization's legal and compliance owners.